**Q: "Forcing account access" came up in our EFS planning call. What is it, and is it a one-off?**

It is one of two ways past `constraints/iam.allowedPolicyMemberDomains`, the Google Cloud constraint that lists whole organizations only and so can't name Anthropic's accounts individually. For customer-owned storage in Enterprise Frontier Safeguards (EFS, in beta), it has three moves: take the constraint off the bucket's project, apply the Terraform setup file, and put the constraint back.

Don't count on doing it once. Any later apply that adds or replaces a grant needs the same removal and restoration around it. The alternative is to enforce `constraints/iam.managed.allowedPolicyMembers` on the project, with your organization and the required accounts, and then override the domains constraint.